Priya manages a small bakery and wants to thank her bookkeeper by paying for a few months of Claude as a present. She looks for a way to buy it, finds none, and wonders whether she should check again next week.

What she has in mind is a Claude gift subscription, a plan that one person buys and another person redeems. Gift subscriptions are currently unavailable to purchase, so Priya can't buy one at this time. Anthropic also has no date to share yet for when purchasing will be available again. Priya therefore shouldn't promise her bookkeeper the present by a particular day, because no return date has been given that she could plan around.